**Worked Example: From a Room Photo to a Saved Quote with Flume**

This example follows a designer using Flume, a tile and vinyl flooring plugin in the Claude marketplace. Each step relies on a capability that the plugin's listing describes.

**Starting point.** The designer has a photo of a finished room and wants similar tile for a US project. Flume can identify the tiles in a room photo, and it can also find products that look like a photo, so the picture is a usable input.

**Widening the options.** A client then sends a link to a tile seen elsewhere. The designer pastes the link, and Flume finds alternatives to that product. A product name would serve the same purpose, because the plugin finds alternatives from either a pasted link or a name.

**Narrowing down.** The designer asks for a shortlist. Flume also supplies product specs and information on where each product can go, which the designer compares across the candidates.

**Pricing.** Next comes an instant quote. Flume's instant quotes cover ZIP codes in the contiguous US, so the designer confirms that the job's ZIP code falls within that area.

**Keeping the work.** The chosen products and the instant quote can both be saved to a Flume project. If the designer wants to take the matter up with the company, the plugin can send a pricing request or a message to Flume's sales team.